# How to prepare a data-consolidate run in Claude for Manufacturing

The `data-consolidate` skill in Anthropic's Claude for Manufacturing plugin builds a plant's working dataset. It gives Claude these preparatory instructions.

**1. Locate the plant setup.** Stay in the task's own folder and never `cd` into the plugin. Run:

```
python3 -I <this skill's folder>/../../shared/scripts/plant_setup.py find
```

Then carry out its `setup_page_first` step, read the profile at `profile_path`, and read any rate at `rates_path`, following `../../shared/replies.md`.

**2. Pick up the machining details.** The map from machine class to work center and cell, the time units, and anything else about machining come from `### Machining data` inside the `## Plant context` block. The `onboarding` skill writes that block. If `### Machining data` is missing, say so once and continue without it.

**3. See which connectors are live.** None is required. When connected, the skill reads the ERP, or enterprise resource planning system (Oracle NetSuite or Infor M3), a CMMS maintenance connector (Limble is the worked example), and the Microsoft 365 export folder. A run can proceed on files alone or on connectors alone.

**4. Prepare the ERP pull.** Five inputs come from the ERP by connector: the item or part master, sales orders, production work orders, purchase orders and suppliers, and inventory positions. On Infor M3, read `../../shared/erp-connectors.md` before pulling. That file states which M3 call fills each input and what M3 does not provide.